SDK usage, configuration, functionality and adherence to official documentation are the four areas checked in a new Claude Agent SDK application once it has been set up. Running the check is not the last step: Claude is told to read the resulting verification report and address any issues. This description comes from the `/new-sdk-app` command of the Agent SDK Development Plugin (`agent-sdk-dev`) in anthropics/claude-plugins-official, which assigns the checking to `agent-sdk-verifier-py` for Python and `agent-sdk-verifier-ts` for TypeScript.